# How to Prepare for Part 3 of employment-legal Setup

Part 3 of the cold-start-interview skill, in the employment-legal plugin of Anthropic's claude-for-legal repository, takes about 3-4 minutes. Setup is started with:

```
/employment-legal:cold-start-interview
```

**1. Find out where leave data lives.** The opening question of Part 3 is whether the company has an HRIS (an HR system such as Workday, BambooHR, Rippling, ADP or another) that tracks employee leave, and whether legal has read access. If legal can read it, the system name is recorded. The entry is "manual" when there is no HRIS, when legal lacks access, or when the system has no leave tracking module.

**2. Know what that answer changes.** It feeds /leave-tracker and /log-leave. HRIS access lets the tracker pull leaves automatically. Otherwise the tracker runs off a local register file that you keep up to date by hand. In that case, list the leaves that are currently open and add them with:

```
/employment-legal:log-leave
```

**3. Gather two kinds of material.** You will be asked for the current version of your employee handbook and for recent employment documents. The skill describes these seed documents as the most important part of the interview, because it wants to see how your team actually works, beyond what the written policies say.

**4. Connect a research tool before your first review.** The skill advises this because, without such a tool, every citation is flagged as unverified. Once one is connected, citations are verified against a current database. Cowork users connect it under Settings → Connectors, and Claude Code users authorize it when a skill prompts them.